**Q: Our company is on Claude's Team plan. A colleague told me the new Projects beta is for Enterprise customers only. Are we left out?**

Your colleague is mistaken about that. The Claude changelog says the new Projects is in beta on both Team and Enterprise plans, so the Team plan is included alongside Enterprise.

The changelog describes the new Projects as the place where Claude runs related work as parallel threads, meaning several lines of related work that proceed side by side. Keep the release status in mind when you plan around it: on Team and Enterprise plans alike, the new Projects is listed as a beta.